Showing several key performance indicators (KPIs) together is best done with small multiples, and a dashboard made of separate charts is the other route. Measuring performance against a target points to a bullet chart; a gauge can stand in, provided that just one KPI is displayed. Both pieces of advice come from the chart selection guide of the data-visualization skill, which Anthropic includes in the Data Analyst plugin of its anthropics/knowledge-work-plugins repository.